**Sorting a brand into headings**

A full set of brand rules mixes appearance, wording and process, and one cookbook example from Anthropic keeps them under separate headings. Looks go under visual standards (palette, typography, logo usage) and under document standards for each format. Wording goes under content guidelines (tone, standard phrases, data presentation). Brand identity opens the file, while quality standards, application instructions, scripts and notes close it. That structure belongs to the `applying-brand-guidelines` skill in the claude-cookbooks repository.